**Q: To redline "30 days" into "60 days", I'd delete the sentence and insert the new one. That's what the claude-agent-sdk-demos docx skill wants, right?**

No, the skill labels that version bad. Its good version deletes only "30" and inserts "60". For unchanged text, Claude preserves the original run's RSID, the identifier in the `w:rsidR` attribute, by extracting the original `<w:r>` (run) element and reusing it:

```python
# BAD - Replaces entire sentence
'<w:del><w:r><w:delText>The term is 30 days.</w:delText></w:r></w:del><w:ins><w:r><w:t>The term is 60 days.</w:t></w:r></w:ins>'

# GOOD - Only marks what changed, preserves original <w:r> for unchanged text
'<w:r w:rsidR="00AB12CD"><w:t>The term is </w:t></w:r><w:del><w:r><w:delText>30</w:delText></w:r></w:del><w:ins><w:r><w:t>60</w:t></w:r></w:ins><w:r w:rsidR="00AB12CD"><w:t> days.</w:t></w:r>'
```

In the good version, the runs on both sides of the change keep `w:rsidR="00AB12CD"`.